**Running `/teaser` in the Investment Banking plugin without a company name just fails, right?**

No, the command file covers that case. The file for the `/teaser` command, at plugins/vertical-plugins/investment-banking/commands/teaser.md in Anthropic's anthropics/financial-services repository, tells Claude to load the plugin's `teaser` skill and create a blind teaser, meaning an anonymous one-page company teaser, for the specified company. Its instruction on the argument reads: "If a company name is provided, use it. Otherwise ask the user for the company details to anonymize."

That gives two paths. When a company name follows `/teaser`, the command has Claude use that name. When the command is run with no name, it has Claude ask the user for the company details that should be anonymized in the teaser.